**Valuing a stock against its peers in an initiation report**

Why these 5-10 peers, why this multiple, and why the target company deserves a premium or discount: an initiation report built with Anthropic's initiating-coverage skill has to answer all three questions. The multiple choice is framed as EV/EBITDA vs. EV/Revenue vs. P/E (EV meaning enterprise value, P/E meaning price to earnings). Peer statistics are summarized as max, 75th percentile, median, 25th percentile and min, and the result is a value per share. The skill's Task 5 reference, in the anthropics/financial-services repository, calls this part of the report Comparable Companies.